After an enterprise team writes a marketing brief, content still has to be authored, assets tagged, governance applied, QA performed and pages optimized for AI search before the campaign goes live. One platform whose AI agents take on these jobs is Gradial. The company behind it is a North American startup in the software industry, and Anthropic's customer story describes the product as AI-native and aimed at enterprise marketing execution.